**Q: Our team wants to start pulling data through the Ahrefs API, but I'm not sure what we're allowed to call or how usage gets counted. Does the Ahrefs Skills - Automations.app plugin help with that planning?**

It has a skill for this, named ahrefs-api-readiness. According to the plugin's listing in the Claude marketplace, the skill plans read-only use of the Ahrefs API. That plan takes in four things: permissions, endpoint entitlements, usage units and licensing. Your question about what you may call falls under permissions and endpoint entitlements, and your question about how usage is counted falls under usage units. The planning is scoped to read-only API use, in line with the plugin as a whole, whose twelve Agent Skills are all described as read-only.